**The wrap-up turn in the Claude Cookbook zoom-tool recipe**

The wrap-up turn is a single Messages call with no tools attached. The recipe, written for the Anthropic Python SDK, issues it when a `client.beta.messages.tool_runner` run finishes without any text answer, usually because the iteration budget ran out while the model was still zooming into the image. A user message telling the model to answer now is appended to `transcript`, the runner's message history, and the reply becomes the final result.

```python
transcript.append(
    {
        "role": "user",
        "content": (
            "You have used your zoom budget. Answer the original question now, "
            "based on everything you have seen."
        ),
    }
)
wrap_up = client.beta.messages.create(model=model, max_tokens=8192, messages=transcript)
```